The tenant and organization configuration pages in the Claude for Government portal govern how Claude Desktop behaves once a device has the bootstrap address, the setting that points the app to Claude for Government. These pages control which products and features are available, model access, connectors, usage limits, and a banner message. The resulting configuration is delivered to each user when that user signs in.